**Q: My team is excited about Claude agents because one build seems to cover everything. Is there really no downside?**

The appeal is real, but there is a downside. An agent is Claude given a goal and a set of tools and left to decide how to combine them. That flexibility means you can build one agent, check that it works reasonably well, and deploy it against a wide variety of tasks. Claude Academy's course on Claude with Google Cloud's Vertex AI names this as the reason developers find agents attractive, and it also warns that the approach has significant drawbacks in two areas: reliability and cost. For tasks where your team knows the exact steps, a workflow, meaning a predefined sequence of steps, is the better fit.